**My teammate says that assigning a Zoom Video SDK license or turning on a feature is often an admin job, with no code to change. True?**

Your teammate is right. The Video SDK licensing reference in the Zoom Plugin for Claude, a partner-built plugin in Anthropic's knowledge-work-plugins repository, puts it this way: "This is often not a code change, it’s configuration." For requests to "assign license" or "enable feature", it says the answer typically has two parts. Confirm the account and admin configuration in the Zoom portal or Marketplace, and confirm that the SDK credentials come from the correct account. The wording is "typically" and "often", so configuration is presented as the common explanation and not the only possible one.